**Where did the string "running" go in Go and C#?**

On the wire, a slow tool call that your application answers early has `status` set to `"running"`, which is the core of async tools in the Claude Messages API. Go and C# developers express that value with a constant from the SDK. Leave `is_error` off such a block, because the two fields exclude each other. Inside a Go `anthropic.ToolResultBlockParam`, write:

```go
Status: anthropic.ToolResultBlockParamStatusRunning
```

Inside a C# `ToolResultBlockParam`, write:

```csharp
Status = ToolResultBlockParamStatus.Running
```

The names differ by a dot: Go has one identifier, while C# has `Running` as a member of `ToolResultBlockParamStatus`.